At 6:30 every Monday, a brief can arrive in Slack covering four things: cash, weekend sales, the week ahead, and the single item that needs attention that day. Nobody has to request it. The brief is one example of recurring work, alongside follow-ups, overdue invoices and reorders, that is configured a single time and then repeats on the owner's chosen schedule in Anthropic's Claude for small business.